An admin who wants to know what was spent on work carrying a given cost code, for instance CC-1042, has a place to look in Claude Enterprise. In the beta of tags on chats and sessions announced December 11, 2026, users tag their chats, Claude Code sessions, and Cowork tasks, and the results appear for admins on a page called Spend by tag.